**New to multi-agent code here. In the Claude Cookbook's async multi-agent orchestration recipe (Python), where is each agent's state kept, and how do agents get their names?**

A shared `Hub` class holds it. Every agent gets an inbox list, an `asyncio.Event` for blocking waits, and a status entry:

```python
class Hub:
    def __init__(self):
        self.inbox: dict[str, list[dict]] = defaultdict(list)
        self.event: dict[str, asyncio.Event] = defaultdict(asyncio.Event)
        self.status: dict[str, str] = {}
        self._ids = itertools.count(1)

    def register(self, name: str):
        self.status[name] = "active"
        _ = self.inbox[name], self.event[name]

    def new_name(self, prefix="helper") -> str:
        n = f"{prefix}{next(self._ids)}"
        self.register(n)
        return n
```

Call `register(name)` when you choose the name yourself; it marks that agent "active". Call `new_name()` when you want one generated: it builds a numbered name such as `helper1` from the prefix, registers it and returns it.